# How to create a Message Batch with the Python SDK

A Message Batch sends many requests to the Claude API in one call. Working with one has three stages: submit all the requests, collect the results after Claude finishes, and then see which requests succeeded or failed so that the failures can go out again in a new batch. These instructions cover the first stage, using support tickets as the example.

1. **Pick an ID for each request.** This is the `custom_id`, and it returns with the result. It has to be unique within the batch, between 1 and 64 characters, and limited to letters, numbers, hyphens and underscores. A ticket's own ID, such as `tkt-20931`, is the easiest option.
2. **Write the request.** It goes in `params` and takes the fields you would give `client.messages.create()`, such as `model`, `max_tokens` and `messages`.
3. **Submit the whole list** with `client.messages.batches.create()`.

```python
import anthropic
from anthropic.types.message_create_params import (
    MessageCreateParamsNonStreaming,
)
from anthropic.types.messages.batch_create_params import Request

client = anthropic.Anthropic()

# tickets maps each ticket ID to its text
requests = []
for ticket_id, text in tickets.items():
    prompt = f"Summarize this support ticket in one sentence:\n\n{text}"
    requests.append(
        Request(
            custom_id=ticket_id,
            params=MessageCreateParamsNonStreaming(
                model="claude-opus-5-5",
                max_tokens=4096,
                messages=[{"role": "user", "content": prompt}],
            ),
        )
    )

batch = client.messages.batches.create(requests=requests)
```

The last line returns immediately, before Claude has answered a single request, so `batch` holds no summaries. Its `processing_status` begins as `in_progress` and becomes `ended` once every request has finished. Keep `batch.id`, which the later stages use to check on the batch and fetch its results.